Identifying the customer is a per-request duty once a platform has onboarded them to Enterprise Frontier Safeguards (EFS) on Claude Platform. No Claude API call made for that customer goes out without their user profile ID, and each call travels through whichever workspace fits it. Protected health information stays out of any workspace where EFS is turned on. The platform takes the ID that it stored with its customer record and passes it as the value of a request header named `anthropic-user-profile-id`.